A connect token for a Claude Enterprise MCP tunnel is a credential that a tunnel client connects with. An Owner creates it on the tunnel's page in claude.ai by clicking **Create connect token** under **Connect tokens**, entering a name, and selecting a lifetime under **Expires in**. The token is shown once, so the Owner copies it immediately and records when it expires. Any tunnel client that connects with this token can receive any request for the tunnel.